**Q: When in EFS onboarding do I deal with storage for a customer who brings their own bucket and key? Before marking them?**

It comes later than that. In Enterprise Frontier Safeguards (EFS) onboarding you first check that the customer is eligible, then create and mark their user profile, then wait for Anthropic's approval, which you read from `programs.efs.status` on the profile. Setting up the customer's bucket and key is the step that follows the wait for approval.

This step applies when the customer holds their own key and bucket. For such a customer, do it next, ahead of the step where you add their user profile ID to every request.